**Q: Our team cares a lot about accessibility, and we'd like to tune how strict the comments are. Are the settings of the Claude marketplace's Code Review plugin fixed?**

They aren't fixed. You can customize the Code Review plugin by editing the command configuration, and two things are adjustable there. One is the confidence threshold, which determines how high a finding must score on the plugin's 0-100 confidence scale before it is posted as a comment; the default is 80. The other is the focus areas, for which the plugin's listing names security, performance and accessibility. Your team could therefore set accessibility as a focus area and change the threshold in the same configuration.